**Using the Zoom Video SDK with Zoom For Government through a package version**

To run the Zoom Video SDK against Zoom For Government (ZFG), the Zoom plugin for Claude describes two routes, and both presume a separate SDK key from marketplace.zoomgov.com. Option 1 changes the installed dependency, and its initialization call passes just two arguments:

```javascript
client.init('en-US', 'Global');
```

Option 2 uses a custom web endpoint instead. What makes the first route work for ZFG is the ZFG-specific dependency entry, `"@zoom/videosdk": "1.11.0-zfg"`.